**Q: How disruptive is moving to Claude's unified HIPAA configuration?**

That depends on where your Enterprise organization starts.

- **Chat-only HIPAA configuration:** many settings turn off, and some features become unavailable.
- **Claude Code and Cowork (local mode) configuration:** this has the fewest changes. You keep your coverage, and no feature you can use today becomes unavailable. Up to four kinds of settings turn off, only if they're on, and an Owner can turn them back on in Organization settings.
- **HIPAA not enabled:** you get all the chat-only changes, plus the limits that come with enabling HIPAA.
- **Zero data retention (ZDR) for Claude Code:** your account team first helps you replace ZDR, and then the chat-only changes apply.

On every path, the configuration can't be undone.